The pia-generation skill in Anthropic's claude-for-legal privacy-legal plugin handles lawful basis purpose by purpose. Under regimes that require an identified lawful basis for processing, with GDPR and UK GDPR as its examples, Claude is told to name the basis for each purpose: contract, legitimate interest, consent, legal obligation, vital interests, public task, or other. It should also research the specific requirements, along with any balancing-test or consent-standard expectations, and cite controlling authority.